**Q: My API key is already stored safely. Is there anything else security-related to think about in a Kotlin MCP client, or can I trust whatever comes back?**

Key storage is one of three security practices for a Model Context Protocol (MCP) Kotlin client, and the other two concern what the client receives and what it runs. First, validate all external responses, so that your code doesn't use unexpected or unsafe data. The result that an MCP server returns from a tool call is one such response. Second, be cautious with permissions and trust boundaries when using tools. This matters in the tutorial client, which executes every tool call that Claude requests through the connected MCP server and sends the results back to Claude.